`risk detection email` is a server log search term for tracing a flagged-session email that should have arrived from a self-hosted Claude Managed Agents server. Search for `refused some addresses` as well, and send a test email. First confirm that a message was due, which is the case only when a daily check finds new high-risk sessions. A check that fails sends nothing, and when a restart fails a daily check, the email waits for the next daily check.